**Why a background shell command stops after 30 minutes**

A shell command launched with `run_in_background` in a Claude Agent SDK for TypeScript session is bounded in time: 30 minutes by default, 2 hours at most. A host learns about a stop at the limit from the `stopped` task notification, which includes the reason. The bound arrived in release 0.3.285 for both the Bash tool and the PowerShell tool, and it is controlled by their `timeout` value, which earlier releases had disregarded for background commands.